### Where does the code behind a custom tool live?

**Asker:** I created a cloud environment for my Claude Managed Agents session, so I figured my custom tool would execute there. How do I get my TypeScript function into it?

**Reply:** It stays in your own process. The session announces the call with an `agent.custom_tool_use` event carrying the tool's `name` and `input`. If the call is permitted, your client runs its own function and reports the output in a `user.custom_tool_result` event. `callTool` below is a function that you write:

```typescript
const text = await callTool(event.name, event.input);
await client.beta.sessions.events.send(session.id, {
  events: [{
    type: "user.custom_tool_result",
    custom_tool_use_id: event.id,
    content: [{ type: "text", text }],
  }],
});
```

Check `event.evaluated_permission` first: `"allow"` means run, `"ask"` means confirm beforehand, and a denied call is never run.